A physician who has just agreed to sit on a trial's outside review board asks when its rules get set, what figures she will be shown, and who hears the board's views. The customizable example text in Section 10.1.6, "Safety Oversight", of the FDA/NIH clinical protocol template describes all three. Anthropic's anthropics/healthcare repository carries this template in its clinical-trial-protocol skill.

Under that example, the Data and Safety Monitoring Board (DSMB) operates under the rules of an approved charter, which is written and reviewed at the DSMB's organizational meeting. At that time, each data element that the DSMB needs to assess is clearly defined. The board provides its input to the party that the protocol names in the placeholder `<specify the study sponsor/National Institutes of Health staff/other>`, so the recipient may be the sponsor, National Institutes of Health staff or another specified party.